**Adjusting Escape, the pinned message and the context indicator in VS Code**

Three small preferences in Claude Code for VS Code each have their own setting as of the November 20, 2026 release, version 2.1.330. To choose the point at which the context indicator appears, use `claudeCode.contextUsageThreshold`. For a sent message that scrolls out of view with the conversation and isn't held in place, look to `claudeCode.pinPrompt`. If pressing Escape should no longer halt Claude, switch off `claudeCode.escapeStopsClaude`.